**Q: With `thinking.display` set to `"omitted"` the reasoning is hidden. What does `"updates"` do differently?**

It still hides the reasoning, but it returns progress notes. `"updates"` was added on September 1, 2026 as the third value of `thinking.display`, in beta, and it needs the `thinking-display-updates-2026-08-18` beta header.

Under `"updates"`, reasoning comes back with an empty `thinking` field, exactly as under `"omitted"`. The difference concerns the short progress updates that Claude Fable 5.1, Claude Mythos 5.1, and Claude Fable 5 write between tool calls: those come back as text. You receive at most one `thinking` block before a tool call, so your parser should also handle a tool call that has none in front of it.